Photographers upload captions to a stock-image marketplace, which files each picture under the city where it was shot. The current pipeline asks Claude for JSON in the prompt, then strips stray prose and code fences before parsing.

Structured outputs, the Claude API feature for responses that follow a JSON schema, replace that cleanup. The schema travels in `output_config.format`:

```json
{
  "output_config": {
    "format": {
      "type": "json_schema",
      "schema": {
        "type": "object",
        "properties": { "city": { "type": "string" } },
        "required": ["city"],
        "additionalProperties": false
      }
    }
  }
}
```

This schema describes an object with one required string, `city`, and no other keys. Look at `stop_reason` before parsing. When it is `end_turn`, the JSON sits in the last `text` block of the response. With any other stop reason, the JSON can be missing or incomplete, so the pipeline should handle that case separately.